# User extension controls in Claude Desktop on 3P

Claude Desktop on third-party (3P) lets users add plugins, skills and local MCP servers unless an administrator restricts them. Four keys in the managed configuration do the restricting. All four default to `true`, and setting one to `false` closes one way of adding extensions.

| Key set to `false` | What users lose |
| - | - |
| `isLocalDevMcpEnabled` | Adding local MCP servers in Settings |
| `skillCreationEnabled` | Creating or uploading skills in the app |
| `userPluginUploadsEnabled` | Uploading plugins or creating them with Claude |
| `userPluginMarketplacesEnabled` | Adding or using their own plugin marketplaces in the app |

The skill key and the upload key act on new additions. With `skillCreationEnabled` at `false`, Claude stops offering to create or update skills, yet existing skills keep working. With `userPluginUploadsEnabled` at `false`, the organization's plugins and anything uploaded earlier stay in place.

These two keys also share a menu. In Claude Desktop 19.39161.0 or later, users add skills through **Upload plugin** and **Create a plugin**, so both items remain visible when only plugin uploads are turned off. They disappear once `skillCreationEnabled` is `false` as well.

A fifth key starts from the opposite default. Desktop extensions are `.mcpb` files, and installed ones don't load while `isDesktopExtensionEnabled` is `false`, which is its default. An unset key and an explicit `false` look alike on screen: in the Enterprise Admin Console and in the in-app configuration window, the **Allow desktop extensions** switch appears off while the key is unset. An administrator who wants the explicit `false` turns the switch on, turns it off again, and saves the changes.